**Fable and Mythos model IDs on Google-managed Claude?**

Claude Models on Google Cloud (Google managed), which runs on Google Cloud's Agent Platform, lists three versions of each family:

| Model | ID |
| --- | --- |
| Claude Fable 5.2 | `claude-fable-5-2` |
| Claude Fable 5.1 | `claude-fable-5-1` |
| Claude Fable 5 | `claude-fable-5` |
| Claude Mythos 5.2 | `claude-mythos-5-2` |
| Claude Mythos 5.1 | `claude-mythos-5-1` |
| Claude Mythos 5 | `claude-mythos-5` |

All three Mythos models in the table have limited availability. Claude Mythos Preview is a separate case: it is a research preview, and the Google-managed offering provides it to invited customers. Anthropic's Project Glasswing page has more information about that preview.